**"Soft deprecation" in SEP-2260**

Soft deprecation was the first alternative weighed in SEP-2260, the Model Context Protocol (MCP) proposal created on 2026-02-16. The term meant writing **SHOULD NOT** into the specification, which would have discouraged standalone `roots/list`, `sampling/createMessage` and `elicitation/create` requests without prohibiting them. A standalone request is one that a server starts with no originating client request behind it. The proposal rejected this softer wording and adopted **MUST NOT**, an outright ban for those three request types. SEP-2260 is a Final, historical record, and the current MCP specification governs today's requirements.